**Letting a non-root container save tunnel credentials**

Provisioning output has to be written to the host's `data/` folder by a container that is not root. For MCP tunnels on Claude Platform (research preview), the Docker Compose stack runs as UID `65532`, and `sudo chown 65532:65532 data` grants that user the write access it needs. The proxy only reads: `mcp-proxy` mounts `./data:/data:ro` together with `./config/mcp-proxy.yaml:/etc/mcp-gateway/config.yaml:ro`. The writable mount, `./data:/data` with no `:ro` suffix, belongs to the `setup` service of the programmatic-access flow.